A Go developer maintains a service that turns sales-call notes into follow-up proposals. Fearing that a generous response ceiling would eat into the per-minute allowance, she wrote a function that guesses each proposal's length and sets the ceiling just above the guess.

That function does nothing for rate limits. On the Claude API, the output tokens per minute (OTPM) limit applies in real time and counts only the tokens that the model actually generates. If the ceiling is 8,000 tokens and a proposal runs to 900, then 900 tokens count toward OTPM. A higher ceiling has no rate limit downside.

The parameter is `max_tokens` in the API. It is spelled `MaxTokens` in the Go and C# SDKs and `maxTokens` in the Java and PHP SDKs. She can set `MaxTokens` high enough for her longest proposal and delete the guessing code.